**Briefing: four traps flagged for math-olympiad solvers**

The file solver_heuristics.md, part of the math-olympiad plugin in Anthropic's claude-plugins-official repository, attaches warnings to several of the techniques it recommends to solver subagents. Four of them follow.

**Degenerate small cases.** Solving n=3, n=4 and n=5 by hand, which is Pólya's "specialize" move, is encouraged because the pattern found there is often the proof. Cases with n≤3 may be degenerate, however, so testing has to continue past the first nontrivial case.

**An unjustified WLOG.** WLOG stands for "without loss of generality". When a problem is symmetric in x, y and z, a solver can assume x≤y≤z, but only if the conclusion is symmetric too.

**Exploding recurrences.** Suppose b_{n+1} = P(b_n), where P is a polynomial of degree ≥ 2. The sequence grows doubly-exponentially, so an exact value for a term such as b_30 is out of reach. The remedy is modular arithmetic from the beginning, in ℤ/2^m or ℤ/p^m, with b_n ≡ r_n (mod 2^m) proved by induction on n and not by computing b_n.

**Trusting the symmetric configuration.** Answers that involve √n or log n often come from a structure other than the obvious one. The diagonal, the identity or the "natural" choice frequently gives the worst case. Pure-reasoning solvers are told to break the symmetry on purpose before calling the symmetric choice optimal, by spreading gaps out in grid or covering problems, or by trying extremal sequences that are neither constant nor linear. Deep-mode agents are told to brute-force n=3..8 before theorizing; if n+c√n fits the data instead of cn, the structure has √n-sized blocks.